**I'm on Claude Haiku 4.5 and want each reply to begin straight away with my fixed label, with no intro sentence. Is there a trick for that?**

Use a prefill. Write the opening yourself in an `assistant` message at the end of `messages`, and Claude continues from it. This sets a fixed starting format or skips a preamble.

```python
import anthropic

message = anthropic.Anthropic().messages.create(
    model="claude-haiku-4-5-20251001",
    max_tokens=1024,
    messages=[
        {"role": "user", "content": "Summarize what LLMs are."},
        {"role": "assistant", "content": "Summary:"},
    ],
)
```

This Python SDK request works because the Messages API accepts prefills on Claude 4.5 and earlier models that aren't retired on your platform. Other models return a 400 error. Leave off any trailing whitespace, since a prefill that ends with whitespace also gets a 400 error.